**Same 403 on an EFS mark, opposite advice from two colleagues**

*One says to ignore the 403 when marking a customer as eligible for Enterprise Frontier Safeguards (EFS). The other says to contact Anthropic. Who's right?*

Either can be, depending on how your customers get EFS on Claude Platform. If they apply to Anthropic directly, your platform doesn't mark customers and doesn't get the eligibility list. In that setup the 403 error on a mark is expected and needs no fix, and the same holds for the 404 error on the request for the newest list version.

If your customers don't apply directly, a 403 on a request that marks a customer is a matter for your Anthropic account team, so ask them.